The word "test" in `environments/test.yaml` keeps confusing newcomers to a birdwatching app, so a developer changes the file name to `environments/staging.yaml` and runs `ant apply .`. He expects nothing to happen, yet the plan shows an environment to create.

`ant apply` is the `ant` CLI command (version 1.30.0 or later) that manages Claude API resources from files. Its lockfile, `claude-lock.json`, records resource IDs under each file's path. A rename therefore doesn't carry over to the resource. The new name declares a new environment, while the old name counts as a deleted file, which produces a warning and leaves the old environment where it is.

If the rename is worth keeping, he removes the leftover explicitly:

```bash
ant apply --prune .
```

Pruning archives the old resource, or deletes it in the case of a skill. Until he prunes, both environments exist.